**Code review: user profile creation in a request handler (Claude API, Python SDK)**

The product is a writing assistant sold to companies, and this change adds user profiles, which attribute Claude API requests to end customers.

```python
def handle(person_name, text):
    profile = client.user_profiles.create(
        name=person_name,
        access_type="passthrough",
    )
    return client.messages.create(
        model="claude-opus-5-6",
        max_tokens=16000,
        messages=[{"role": "user", "content": text}],
        user_profile_id=profile.id,
    )
```

**Creation runs on every message.** `POST /v1/user_profiles` is not idempotent, so it can't serve as a get-or-create lookup. Register each customer a single time during onboarding, keep the returned `uprof_` ID in our customer table, and have `handle` load it from there.

**The profile is named for an individual.** Our customers are companies. A customer company gets one profile, and everyone who works there shares it. Look up the ID by the company that the person belongs to.

**The access type is wrong.** `passthrough` describes a customer that buys API access from us. These companies use our product, so delete the `access_type` argument and let it default to `application`.

**Check the key in the deployment config.** The pull request description proposes an Admin API key for profile creation, and `/v1/user_profiles` on the Claude API doesn't accept one. Supply a Developer API key or a `workspace:developer` token, belonging to a person or service account with the developer role or higher.

Passing `user_profile_id` to `client.messages.create` is correct and should stay.